**`old_str` appears twice in the file. Should my handler just edit the first hit?**

*This is for the `str_replace` command of the Claude API text editor tool, in Python.*

Return an error instead. `str_replace` takes `path`, `old_str` and `new_str` and replaces exactly one occurrence. Zero matches is an error, and so is more than one match:

```python
def str_replace(target, old_str, new_str):
    text = target.read_text()
    count = text.count(old_str)
    if count != 1:
        raise ValueError(f"expected exactly 1 match, found {count}")
    target.write_text(text.replace(old_str, new_str))
```

Here `target` is the `path` after it has been resolved and checked against your project root, since the raw value is untrusted model output. Report the failure in a `tool_result` with `"is_error": true` and the error text as `content`, so that Claude can recover.